**Shipping an update to an organization-owned Plugin**

To give members a newer release of a Plugin that the organization owns, upload the files of the new version through the Claude API. Members are then served that upload, unless the served version of the Plugin has been pinned, in which case they keep getting the pinned one. The upload goes by `POST` to `/v1/organizations/plugins/{plugin_id}/versions`, the endpoint called Create Plugin Version.